Claude, when connected to Benchling and asked to compare studies stored there, works in two stages. It connects to Benchling's agents to retrieve the study data, and it then synthesizes that data into a comprehensive summary with the key differences highlighted. A request to compare studies ST042 and ST043, for instance, returns a summary that points out their different animal models and dose ranges.